**Recipe: estimated Claude Code spend per model, in Python**

This function totals one day's tokens and estimated dollars for each Claude model. It calls the Claude Code Analytics API over HTTP with the `requests` library and needs Admin API credentials. The API is available on the Claude API, and Claude Platform on AWS shows Claude Code usage on the Console's **Usage** page instead.

```python
import os, requests
from collections import Counter, defaultdict

URL = "https://api.anthropic.com/v1/organizations/usage_report/claude_code"
HEADERS = {"anthropic-version": "2026-10-21",
           "x-api-key": os.environ["ANTHROPIC_ADMIN_KEY"]}

def spend_by_model(day):
    totals = defaultdict(Counter)
    params = {"starting_at": day}
    while True:
        body = requests.get(URL, headers=HEADERS, params=params).json()
        for record in body["data"]:
            for entry in record["model_breakdown"]:
                t = totals[entry["model"]]
                t.update(entry["tokens"])
                t["cents"] += entry["estimated_cost"]["amount"]
        if not body["has_more"]:
            break
        params["page"] = body["next_page"]
    return {m: (t["cents"] / 100, t) for m, t in totals.items()}
```

The inner loop walks `model_breakdown`, where each entry names a `model` such as `claude-opus-5-6`. The entry's `tokens` object has four counters, `input`, `output`, `cache_read` and `cache_creation`, and `estimated_cost` covers that model only.

Division happens once, at the end. `amount` is in US cents, so 113 becomes $1.13. No currency conversion is needed, because `currency` never differs from `USD`. Label the output as an estimate.

The outer loop is the standard paging sequence. It sends a first request, to which `limit` could be added. It then repeats with `page` set to `next_page` for as long as `has_more` is `true`, and it stops at `false`.

The function has no duplicate check. The cursor encodes the position of the last record, and a pagination session holds a consistent data boundary, so newly arriving data does not cause records to be skipped or repeated. Cursor paging is there for organizations with large numbers of users.